An auction house's developer is sketching the loop that feeds jobs to a lot-description agent and has pencilled in a branch to filter out queue entries that are not agent sessions.

That branch can be erased. In a Claude Managed Agents self-hosted environment, the work queue may yield non-session items, and `handle_item` deals with them itself: it skips them and force-stops them. A drain loop therefore needs no check of `work.data.type` and can forward everything the poller claims. In Python:

```python
async for work in client.beta.environments.work.poller(
    environment_id=environment_id,
    environment_key=environment_key,
    block_ms=None,
    reclaim_older_than_ms=2000,
    drain=True,
    auto_stop=False,
):
    # no work.data.type check needed
    await client.beta.environments.work.worker(workdir="/workspace").handle_item(
        work_id=work.id,
        environment_id=environment_id,
        session_id=work.data.id,
        environment_key=environment_key,
        work_secret=work.secret,
    )
```

The same holds for `handleItem` in TypeScript and `HandleItem` in Go, which are the same method under each SDK's naming.